Interactive content that comes from a Model Context Protocol (MCP) server may come from an untrusted party, so a host application that displays it has to consider security carefully. MCP Apps responds by confining every piece of UI content to an iframe that is sandboxed and has restricted permissions. SEP-1865 (created 2025-11-21, a Final record of the accepted design) lists this mitigation as iframe sandboxing, alongside predeclared templates, auditable messages and user consent.